The Entra app is registered, and a school district's IT lead now has a tenant ID and client ID on a sticky note. She can't tell where in Claude's admin tools they belong.

They go into a new server entry for the local Microsoft 365 connector, the built-in server that Claude Desktop on 3P runs on each user's device. An administrator can create the entry in either of two places:

- **Enterprise Admin Console**: go to **Organization settings > Desktop 3P > Connectors**, and under **Managed MCP servers** select **Add**.
- **In-app configuration window** in Claude Desktop: open **Connectors** and select **Add server**.

Either way, she chooses **Microsoft 365** under **Built-in servers** and fills in **Tenant ID** and **Client ID**. Teachers cannot add the server themselves, because it activates only from managed configuration.